**I'm building a cost report per workflow run and planned to parse token counts out of the `workflow_run` events. Good plan?**

That plan won't work, because `workflow_run` events in Claude Managed Agents (beta) carry no usage figures at all. A dynamic workflow run does its work in threads, which are context-isolated event streams inside the session, and each of those threads reports its own `usage`. Build the report from the `usage` of the threads that belong to the run. The per-thread endpoints let you list and retrieve a session's threads:

```
GET /v1/sessions/{sid}/threads
GET /v1/sessions/{sid}/threads/{tid}
```

The run's model requests also count toward the session's overall usage and budget, so they are already part of the session's total.